Prompt caching on the Claude API starts each enabled request with a lookup. The system checks whether the prompt prefix, up to a specified cache breakpoint, is already cached from a recent query. If it finds a match, it uses the cached version, which cuts processing time and cost. If not, it processes the full prompt and caches the prefix once the response starts.